**Saving EFS buckets without your own key**

A platform that created no encryption key for Enterprise Frontier Safeguards (EFS, beta) on Google Cloud sends only its project and buckets to Anthropic. The leading number identifies the project that calls Claude, which can differ from the project holding a bucket. Terraform's output supplies the bucket name and bucket project number for every region. A platform with a key would add its ID per region in the customer-managed encryption key argument, `cmek`, omitted from this Python SDK `data_controls.update` call:

```python
client = anthropic.Anthropic()

client.beta.organization.providers.google.projects.data_controls.update(
    "123456789012",
    storage={
        "type": "enabled",
        "buckets": {
            "us": {
                "project_number": "BUCKET_PROJECT_NUMBER",
                "bucket_name": "YOUR_BUCKET_US",
            },
        },
    },
)
```